**Video and screen share in Zoom RTMS, compared**

Zoom RTMS treats regular video and screen share as two different streams. The RTMS media-types reference in the partner-built Zoom plugin for Claude documents separate events, message types and settings for them.

| | Video | Screen share |
|---|---|---|
| Event | `video` | `sharescreen` |
| msg_type | 15 | 16 |
| Codecs | H.264 (7), JPG (5), PNG (6) | JPG (5), PNG (6), H.264 (7) |
| Resolutions | SD (1), HD 720p (2), FHD 1080p (3), QHD 2K (4) | the same four |
| Frame rate | 1-30 fps, typically 25 | 1-5 fps for static content, 15-30 fps for animations |
| Callback buffer | H.264 NAL units | JPG/PNG image or H.264 frame |

The two streams offer the same codecs and resolutions but are tuned differently. For video, the reference states a rule: JPG or PNG at 5 fps or lower, and H.264 above 5 fps. Its video table also lists a data option, which can be single active (3), speaker view (4), gallery view (5) or single individual stream.

The plugin's examples show the contrast. Video is H.264 at 720p and 25 fps following the single active speaker, and screen share is JPG in HD at 1 fps for static slides.

```javascript
const videoParams = { codec: 7, resolution: 2, fps: 25, data_opt: 3 };
const deskshareParams = { codec: 5, resolution: 2, fps: 1 };
```

Each stream has its own handler, and both callbacks receive `{ buffer, userName, timestamp }`. A video buffer can be decoded with FFmpeg, saved or streamed.

```javascript
RTMSManager.on('video', ({ buffer, userName, timestamp }) => {
  videoDecoder.decode(buffer);
});

RTMSManager.on('sharescreen', ({ buffer, userName, timestamp }) => {
  saveScreenCapture(buffer);
});
```